**Q: Which fields should I expect on a Salesforce Account record when I query it through the REST API?**

The Salesforce REST API reference bundled with the `salesforce-api` skill, part of the salesforce plugin in Anthropic's `anthropics/claude-tag-plugins` repository, gives a list of common fields for `Account`. An sObject is a Salesforce record type, and `Account` is one of them. The fields named are `Name`, `Industry`, `Type`, `AnnualRevenue`, `NumberOfEmployees`, `Website`, `Phone`, `OwnerId` and `ParentId`, together with the billing address fields that the reference abbreviates as `BillingCity/State/Country`. These are common fields, not the complete schema. A query in SOQL, the language that `GET /query` runs, can select a handful of them:

```
SELECT Id, Name, Industry, AnnualRevenue, NumberOfEmployees
FROM Account
LIMIT 10
```